**No password box appears, and requests fail**

Staff at an architecture firm are used to typing a username and password when the office proxy challenges them. In Claude Desktop on 3P (third-party), no such prompt appears and requests simply fail.

Claude Desktop on 3P has no interactive proxy sign-in. Neither the app (the desktop window), the agent (the Claude Code engine), nor the built-in GitHub connector's server can prompt for proxy credentials.

The firm's administrator runs a local forwarding proxy on each device, such as Cntlm or Px, which authenticates to the corporate proxy. She then points either the OS proxy settings or the `egressProxyUrl` managed configuration key at that local proxy. The key takes an `http://` or `https://` proxy URL, requires Claude Desktop 1.44121.1 or later, and is read once at launch, so users must quit and reopen the app after it is set.